Zero data retention eligibility and HIPAA eligibility both extend to the Claude feature that trades response thoroughness against token efficiency. The zero data retention status carries a condition: Covered Models are subject to restrictions. The applicable endpoint is the Messages API path `/v1/messages` when used with `effort`. The feature is the effort parameter, which a request sets in its `output_config` object.